Token counts measured on Claude Haiku 4.5 understate what the same text uses on Claude Haiku 5.5, where it comes to approximately 30 percent more tokens. Prompts need recounting, and `max_tokens` settings and cost estimates need another look, though request and response shapes don't depend on tokenization. The increase comes from the newer tokenizer, which Claude Haiku 5.5 has in common with Claude 4.7 and later models.